A new platform engineer at a shipping company sends a Claude API beta request and gets HTTP status 400. He has no idea how his organization handles encryption keys, yet the error code seems to be about them: `cmek_not_ruled_out`.

CMEK stands for customer-managed encryption keys. The Claude API's Beta reference explains the code this way: "The request is not supported for an organization that may use customer-managed encryption keys." The word "may" matters, because this code covers an organization for which such keys are a possibility. A different code, `cmek_operation_unsupported`, covers an organization that does use them.

The error's `details` object is of type `BetaCMEKNotRuledOutErrorDetails`, and it repeats the code:

```json
{"error_code": "cmek_not_ruled_out"}
```

He checks for that string together with status 400 and reports to his team that the refusal concerns the organization's possible use of these keys.